**I'm using a tool just to pull structured fields out of a document with Claude on Amazon Bedrock. After Claude calls it, I need to send something back so the conversation can finish, right?**

Not when the tool exists only for extraction. Your server sends a prompt asking Claude to analyze the data and call a specific tool. Claude answers with a tool use message, and that message already contains the extracted JSON as the arguments of the tool call.

That JSON is the thing you wanted, so your application takes it and ends the conversation there. No follow-up message to Claude is needed. The whole exchange is one request carrying your data and the tool schema, and one response carrying the structured result.